Claude Tag sessions have a plugin ceiling of their own, separate from the cap on update requests in the Claude Tag API (beta, Claude Enterprise organizations only). A session loads no more than 200 plugins, and the count runs across every Bundle that the session uses rather than one Bundle at a time. A Bundle's plugins are the entries in its `plugin_ids` list. After the session reaches 200, it stops loading plugins.